**Mocking up instead of building in Claude Code**

A regular Claude Code artifact is a web page built in HTML, CSS, and inline JavaScript and published to claude.ai. Sometimes you only want a mockup of a poster, a landing page, a screen flow, or a UI. In that case, choose the `/design` command and supply a brief of what to draw. It works from Claude Code v2.1.265 onward in sessions with artifacts, and Team and Enterprise organizations must have the Claude Design template switched on.